**Q: I handle IT for a company that runs Claude Desktop on 3P. Can I hand everyone the same MCP connector so they don't each have to set it up?**

Yes. Deploy it as a managed MCP server, which is a connector that an administrator pushes to users' devices. It can be remote, reached over HTTP or SSE, or local, running on the device over stdio. Once it's deployed, Claude Desktop on 3P adds it to every user's connector list automatically, so nobody has to find and add it by hand. Users also can't remove a managed server from that list.